**I assumed listing a Managed Agents session's files would return only what the agent produced, so I download every entry. Is that right?**

No. When you call the beta method `client.beta.files.list` in the TypeScript SDK with a Claude Managed Agents session ID as `scope_id`, the result also contains the files you mounted yourself, meaning the inputs attached through `resources` at session creation. Check each entry's `downloadable` field and skip the ones that can't be downloaded:

```typescript
const files = await client.beta.files.list({
  scope_id: session.id,
  betas: ["managed-agents-2026-04-01"],
});

for (const f of files.data) {
  if (!f.downloadable) continue;
  const resp = await client.beta.files.download(f.id);
  // save the response body
}
```

With that guard in place, `download` is called only for entries marked as downloadable.